For CI or scripted setups of @quickdesign/cli, the flag to pass to `quickdesign init` is `--no-auth`. Skipping the ffmpeg check takes `--no-doctor`, and installing nothing but the Claude Code skill takes `--skill-only`. The reverse, `--no-skill`, leaves just the doctor check and the login. Existing skill files are overwritten with `--force`, while `--skill-dir <path>` sends the QuickDesign skill to a custom location:

```bash
quickdesign init --skill-dir ~/my/skills/quickdesign
```